The sample create-meeting response in the Zoom plugin's rest-api skill shows what Zoom returns after a meeting is created. It identifies the meeting with a numeric `id` and a string `uuid`, and it lists `host_id`, `topic`, `type`, `start_time`, `duration`, `timezone`, `created_at` and `settings`. Two links complete it: `join_url`, shaped as `https://zoom.us/j/{id}`, and `start_url`, shaped as `https://zoom.us/s/{id}?zak=...`. An excerpt:

```json
"id": 93123456789,
"uuid": "xyzAbC1234==",
"host_id": "abc123def456",
"join_url": "https://zoom.us/j/93123456789",
"start_url": "https://zoom.us/s/93123456789?zak=..."
```